A team running a legal research assistant on the Claude API learns about organization-wide trouble late: someone disables an encryption key, and the first sign is a support ticket. They want Anthropic to notify their on-call server directly.

Organization webhooks on Claude Platform fit this need. An organization webhook endpoint is a URL where Anthropic sends events about your organization, and an encryption key that stops working is one such event. The team hosts the URL, registers it, and handles each event that comes in.

Registration and later changes go through the Admin API under `/v1/organizations/webhooks`. For some event types, the Claude Console can manage endpoints too. The feature is in beta on the Claude API, and its beta header is `webhooks-2026-10-07`.